**Q: An old tutorial taught me to use a low temperature for extraction and a high one for brainstorming. Can I still vary it like that with Claude?**

Only on some models, and only on Claude API version `2023-06-01`. The full 0 to 1 range for `temperature` is available on Claude Opus 4.6, Sonnet 4.6, Opus 4.5 and Haiku 4.5 when the request doesn't use thinking.

Once thinking is on for those four, 1 is the single legal value. Claude 4.7 and later models and Claude Mythos Preview are also held to 1 on that version. A value such as 0.2 comes back as a 400 error in each of those cases. Version `2026-10-21` goes further and takes no `temperature` field on any model, so even 1 fails there.